David James Clarke IV, CEO of Praxis AI, tied his company's aim to tutoring. "There's a clear link between a student's access to tutoring and a student's success," he said in Anthropic's case study, adding that students with tutors graduate faster and get better jobs. He described professors at many universities as overextended and noted that private tutors are beyond some students' means. Praxis, which builds Claude-powered digital twins of professors as virtual teaching assistants, wanted everyone to have that level of personalized guidance.